A crossword publisher has a Python clue checker, a TypeScript editor and a Ruby archive site. All three ask Claude for quick replies and name a backup model for declined prompts. The lead developer expects to need a special helper to blank out the backup's speed.

None of these three SDKs needs one. A fallback entry, the object that names a backup model, takes the language's own null value for `speed`:

```python
{"model": model, "speed": None}
```

```typescript
{ model, speed: null }
```

```ruby
{model: model, speed: nil}
```

What null does depends on the method. In client-side fallback, run by the SDK's middleware, it removes `speed` from the retry. In server-side fallback, run by the Claude API, it means standard speed with the `server-side-fallback-2026-07-01` beta and counts as not set with `server-side-fallback-2026-06-01`.